An inventory assistant for a bike shop was first written on the assumption that every reply is prose. Now the developer has added reasoning and a stock-lookup tool, and one print statement no longer describes what is arriving. A streamed Claude API response may contain text, thinking blocks (the model's reasoning) or tool use, and each type should be handled appropriately. With the `messages.stream()` helper in the Anthropic Python SDK, the stream object is itself iterable, so code can walk the events and branch on `event.type`:

```python
with client.messages.stream(
    model="claude-opus-5-6",
    max_tokens=64000,
    messages=[{"role": "user", "content": "Which tire sizes should we reorder?"}]
) as stream:
    for event in stream:
        if event.type == "content_block_start":
            print(event.content_block.type)
        elif event.type == "content_block_delta":
            print(event.delta.type)
```

Each branch can then route its content to the right place.